Hiro's team at a retail company uses Claude through Google Cloud in the Anthropic-managed setup. He copied a colleague's key-testing command, which called `api.anthropic.com` with an Anthropic API key, and realized it didn't match his environment.

On Google Cloud (Anthropic managed), the Claude API's Validate External Key call, which tests an external key config against the customer's KMS (key management service), goes to `claude.googleapis.com` under his project. It authenticates with a gcloud application-default access token rather than an Anthropic API key:

```bash
curl https://claude.googleapis.com/v1/projects/$ANTHROPIC_GOOGLE_CLOUD_PROJECT/locations/global/claudeOrganization/invoke/v1/organizations/external_keys/$EXTERNAL_KEY_ID/validate \
    -X POST \
    -H 'Content-Length: 0' \
    -H 'anthropic-version: 2026-10-21' \
    -H "Authorization: Bearer $(gcloud auth application-default print-access-token)"
```

Hiro sets `ANTHROPIC_GOOGLE_CLOUD_PROJECT` to his project and `EXTERNAL_KEY_ID` to the key's ID. The location in the path is `global`, and the request is a POST with no body.